A garden-center website displays Claude's plant-care advice in a box that shows raw text. Markdown, the notation that uses asterisks and pound signs for styling, appears there as stray symbols. The developer's prompt handles this with a prohibition only: "Do not use markdown in your response."

One of the particularly effective ways to steer output formatting on current Claude models, including Claude 4.6 and later, is to tell Claude what to do instead of what not to do. The prohibition names an unwanted form but never describes the wanted one. A positive instruction describes the target:

```text
Your response should be composed of smoothly flowing prose paragraphs.
```

The developer replaces the "Do not use markdown" sentence with this one. The prompt now asks for watering and pruning advice as connected paragraphs, which is the form the plain text box can display.